A developer-tools product manager keeps seeing models top public leaderboards and then get a lukewarm response from her users. She wonders whether other companies have hit the same gap. Cursor, maker of an AI coding agent, did. According to Anthropic's July 2026 customer story, Nate Schmidt's team at Cursor noticed over time that public benchmark scores and real developer reception of models had stopped lining up. They responded by building their own internal benchmark, CursorBench. It was designed to capture the messy, underspecified ways engineers actually prompt their models, using tasks that simulate real developer work. Cursor runs all models through CursorBench.